`matter-workspace` is the skill in Product Legal, a Claude marketplace plugin, that manages matter workspaces. Its operations are new, list, switch, close and detach, where detaching means working at practice level. The skill is meant for use when working across multiple clients or matters in private practice and a workspace needs to be created, listed, switched or closed.